**Q: What exactly does the brand-review skill do, and where does it come from?**

`brand-review` is one of the skills in the Marketing plugin, which Anthropic publishes in its GitHub repository anthropics/knowledge-work-plugins. The plugin is designed primarily for Cowork, Anthropic's agentic desktop application, and it also works in Claude Code. The skill reviews marketing content against three things: a brand voice, a style guide and messaging pillars (the key themes a brand consistently communicates). Deviations are flagged by severity, and the review comes with specific before/after fixes. The plugin installs with these commands:

```bash
claude plugin marketplace add anthropics/knowledge-work-plugins
claude plugin install marketing@knowledge-work-plugins
```